**Q: I'm new to all this. A coworker said we could "just tag Claude in Slack." What does that mean, and what happens when I do it?**

Your coworker is describing Claude Tag (beta), Anthropic's product that brings Claude into Slack as a teammate. When you mention @Claude in a channel, it reads the thread, uses the tools that have been connected for it, does the work, and reports back. Claude Tag remembers what happens in each channel, so you don't have to re-explain long-running work each time you return to it. A mention isn't the only trigger, either: Claude Tag can watch a channel and step in on its own, but only when you allow it to do so.